**An extra prompt before a suggested connection**

Marcus, an office manager, is working on a task in Cowork when Claude Desktop suggests linking his Microsoft 365 account. He accepts and sees a notice about work accounts before anything is added. He wonders whether something has gone wrong.

The notice is expected. Claude Desktop v2.7032.0 (2026-09-22) added two messages to Cowork's suggestion flow for connectors, which are the links between Claude and outside services. One was the Microsoft 365 work-account notice, and the other was the health-data consent dialog. They appear before a connector is added from either of two places: a suggestion in the chat, or the suggested-connectors card. Marcus reads the notice at that point, before the connector is added.